On Claude Sonnet 5.5, `{"type": "between_tools"}` turns up-front thinking off, and the Claude API's effort errors treat it as disabled thinking. The following combination therefore fails with a 400 `invalid_request_error`:

```json
{
  "thinking": {"type": "between_tools"},
  "output_config": {"effort": "max"}
}
```

The same happens with `xhigh`. The message says that the effort level is not supported "when thinking is disabled on this model", even though the request never used the word `"disabled"`. Lowering effort to `high` or choosing adaptive thinking clears it.